Predictable stops were the goal for a Java developer at an energy-audit firm: she wanted each long building report in the nightly bulk run to halt after a fixed number of minutes and pick up in the next run.

That control isn't available in batches. On the Claude API, a Message Batch request that enables Resumable Messages (beta header `resumption-2026-10-08`) can't set `server_timeout_minutes`, which is `serverTimeoutMinutes` in Java and PHP and `ServerTimeoutMinutes` in C# and Go. She leaves the field out of her `claude-sonnet-5-5` requests.

The default server timeout isn't a reliable stopping point either, since a batch request that reaches it might keep running instead of stopping. Her code should react to results. If a `succeeded` message has `stopDetails` containing `resumption` with `type` `available`, the request paused, and she resumes it like any other pause by sending its token in a new batch.